# Symbolic links and path refusals in Claude Code

A symbolic link (symlink) is a filesystem entry that points to another path. Resolving a path means following its links to a final location on disk. Claude Code first evaluates a path against its permission rules, then confirms the resolution once more when the tool opens the file or begins the search. When it cannot confirm that the path still ends at the approved place, the read, write or search is refused. Claude receives the refusal as the tool result and the operation does not run, which usually leaves you nothing to do.

Some refusals describe **a link that changed**. `its symlink resolution changed after permission was checked` reports that a link along the path, or at the root of a Grep or Glob search, was replaced between the check and the operation. `its parent-directory symlink resolution changed after permission was checked` reports that a directory on a write path no longer resolves to the approved location. If either repeats on one path, look for a build tool or file watcher that rewrites the link, or ask Claude to use the file's resolved path.

Others describe **a link at the write destination**. A `CLAUDE.md` that is a symlink to `AGENTS.md` produces `it is a symbolic link. Write to the link's target path instead`. A write to a symlinked `.mcp.json` produces `Refusing to write through symlink: <path>. Resolve the symlink and pass the real target path explicitly.` When the containing directory is the link, as with a project's `.claude/` directory linked elsewhere, the text is `Refusing to write into symlinked directory: <path>`.

One more covers **a path with no determinable end**, such as links that form a loop: `where it leads on disk could not be determined (a link on the way could not be examined, or the links do not resolve)`. It did not appear before v2.1.280.